**I'm a bit nervous about this. If I ask Claude to write up a promo with the Email Campaigns - Automations.app plugin, is it meant to go out to my Poptin subscribers right away?**

No, drafting and sending are kept apart. The plugin's `draft-poptin-campaign` skill creates or edits a Poptin newsletter, promotion, or announcement draft with verified sender details, and its description on the Claude marketplace ends with the instruction "never send it as part of drafting." Your promotion is meant to stay a draft at that stage. The listing names sending a test and scheduling with explicit approval among the plugin's other abilities. The plugin is instruction-only, and Poptin is connected separately.